An online tutoring service runs its backend on a dozen server instances. At startup, each instance registers the schools it serves with Anthropic, and one school now has twelve different identifiers.

Those identifiers belong to user profiles, the Claude API records that separate one end customer's traffic from another's. `POST /v1/user_profiles` isn't idempotent: every call makes a new profile, even when `reference_id`, the service's own ID for the school, matches an existing one. Twelve instances calling it produce twelve profiles, while each end customer should have just one.

The fix is to create the profile once, for example during onboarding, and save the returned `id`, such as `uprof_011CZkZCu8hGbp5mYRQgUmz9`, on the school's customer record. Every instance then reads the ID from that record and sends it on requests made for the school, and no instance creates a profile of its own.